**Avoiding duplicate Bundles after a failed request**

When a request to create a Claude Tag Bundle times out or returns a 5xx error, retrying straight away risks a duplicate. The recommended order is a short wait, then a listing of the organization's Bundles, and only then a resend. The care is needed because nothing stops two Bundles from having the same `display_name`, so each repeat of Create Bundle in the beta Claude Tag API produces another Bundle:

```
GET /v1/organizations/claude_tag/bundles
POST /v1/organizations/claude_tag/bundles
```